**Is port 443 enough for the Claude desktop app?**

Opening port 443 for HTTPS covers everything that Claude Desktop sends, with two kinds of exception. The first is the audio of voice calls, which falls outside the HTTPS-on-443 rule. The second is any custom port that has been configured for one of three things: an MCP (Model Context Protocol) server, an LLM gateway, or OTLP. A firewall administrator planning port rules for Claude Desktop should check whether any of those three has its own port.